**`agent.thread_message_received` on a child thread's own stream**

`agent.thread_message_received` in Claude Managed Agents (beta) means that a message arrived on this thread from another thread, where "this thread" is the one whose stream carries the event. Its partner, `agent.thread_message_sent`, means this thread sent a message. Since the naming is relative to the stream being read, a child thread's stream shows the task delegated by the primary thread's agent as `agent.thread_message_received`.